A garden nursery gets seed catalogs from many growers and wants one table of varieties, sowing dates and prices. A single agent reading them all fills its context, and copying mistakes slip through.

A multiagent session in Claude Managed Agents (beta) fits this as a pipeline of different specialists, each an agent with its own model, prompt and tools. A fast extractor, on Claude Haiku 5.5 (`claude-haiku-5-5`) for example, writes one JSON file per catalog. A verifier compares every JSON file with the catalog it came from. The lead applies the verifier's corrections and writes the final table to `/mnt/session/outputs/`.

The JSON files carry the work between stages because all threads share the container's filesystem. Threads do not share conversations, so each task the lead delegates must name its input and output paths: the catalog and target JSON file for the extractor, and both files for the verifier.